A single missed detail could weaken a client's patent in the days when applications were written by hand. To produce one, a patent attorney worked through disclosure materials, interviewed inventors to identify what was novel about the technology, and then scoped claims that captured it. This manual process, from before AI tools, is the challenge set out in Anthropic's case study of Solve Intelligence, which applies Claude to patent work.